The beta header `thinking-display-updates-2026-08-18` unlocks the display setting for progress updates, the notes that supported models such as Claude Opus 5.5 write between tool calls. It accompanies each Messages API request. In the Python SDK, it goes in the `betas` argument of `client.beta.messages.create`:

```python
betas=["thinking-display-updates-2026-08-18"],
```

Amazon Bedrock (bedrock-runtime) handles it differently, and there the same value is placed in the `anthropic_beta` array of the request body.